A request to Claude on Google Cloud's Vertex AI has to state which Claude model should answer, how long the response may be at most, and what conversation history Claude should read. In the Anthropic Python SDK, those three pieces of information are the required parameters `model`, `max_tokens` and `messages`. They are passed to the function at the center of making requests, `client.messages.create`, called on an `AnthropicVertex` client:

```python
model = "claude-haiku-4-5@20251001"

message = client.messages.create(
    model=model,
    max_tokens=1000,
    messages=[{"role": "user", "content": "What is quantum computing?"}]
)
```